**Replacing a polling loop with a stream**

To show progress while an agent assembles a moving-day checklist, a relocation app's worker writes status rows to a table, and the frontend queries that table every two seconds. Messages, tool output and progress notes each have their own homemade format.

In Claude Managed Agents, Anthropic's beta agent harness, all three are one kind of thing. Events are the messages exchanged between the application and the agent, and they include user turns, tool results and status updates.

The flow has two directions. The app starts a session, which is a running agent instance, and sends the customer's request as a user event. Claude then runs tools autonomously, and results stream back through server-sent events (SSE). The backend reads that stream and passes updates along to the interface as they arrive, which makes the status table and its timer unnecessary.